`claude daemon stop --any` stops Claude Code's on-demand background service. It is the restart step after you configure a corporate launcher, the script set in `CLAUDE_CODE_PROCESS_WRAPPER` (v2.1.208 or later, ignored on Windows) through which Claude Code starts its own processes. The service reads that variable once at startup, so a copy that was already running keeps launching unwrapped processes. After the stop, the next command that needs the service, such as `claude agents`, starts a wrapped one.

```bash
claude daemon stop --any
claude agents
```

Open `claude` sessions also read the variable only at startup, so restart them afterward.